**My Agent Skill ships with both reference docs and helper scripts. Are they charged against the context window the same way?**

They start out the same and differ once used. Both count as Level 3+ resources, the files bundled in a Skill's directory alongside `SKILL.md`, and neither costs any tokens until Claude accesses it. A reference file such as `REFERENCE.md` loads into context when Claude reads it, so its text takes up tokens from then on. A script such as `fill_form.py` is handled differently: Claude runs it through bash, and the only thing that enters context is the output it produces.